**Do I have to keep reminding Claude of what I asked for?**

*I'm using Claude Opus 5.5 to figure out why Bayesian reasoning never clicks for me, and then to build lessons. Out of habit I end every message with "and remember to check my reasoning as we go." Is that necessary?*

No. When Claude Opus 5.5 is diagnosing a misconception and building lessons around it, you don't need to repeat your requirements or tack on "and remember to..." reminders. State what you want once, upfront. A good opening message names the step where you lose the thread, says what a good explanation would let you do afterward, and lists what you want built, such as an interactive lesson or a workbook. After that, your messages can simply answer Claude's questions.